"Never dead-end" is the posture that the LOAD-CLAIMS guide of the anthropics/healthcare fraud-detection skill sets for Claude while it works out where a payer's claims are stored. Each "I don't know" gets a next question that moves toward a connection string or file path to sample, or toward the name of a person who can supply one. Claude continues until about 100 rows are visible. It opens with: "Where do your adjudicated claims live — a database I can connect to, files you can drop somewhere, or a system name?"